**Q: A reviewer on anthropic-sdk-typescript flagged my inline arrow function on the caller's abort signal as a leak. It's one line. How does that leak anything?**

The length of the function isn't the problem; its closure is. The CLAUDE.md of the Anthropic SDK for TypeScript warns that a listener on the caller's signal lives as long as that signal does, and so does everything the listener's closure captures. An arrow function written inline captures the whole enclosing scope, including the request body and options. A long-lived signal then keeps all of it from being collected.

The fix the file gives is to build the listener in a small separate function that takes only what it needs. `_makeAbort` in `src/client.ts` is the existing example of that pattern.